Memory, the Markdown notes that Claude keeps about a user in Claude Desktop on third-party (3P), includes an after-answer check in Claude Desktop 20.24353.0 or later. Once it has answered, Claude checks whether to save something to the memory files. Every such check sends the conversation to the organization's inference provider again, and that uses more tokens. Turning off memory is the way to avoid this cost.